Code that searches an incoming Claude Managed Agents webhook for grading results or a credential's secret value will come up empty. Anthropic leaves details such as `outcome_evaluations` and credential secrets out of the body on purpose and sends just the event type with the IDs of the resources involved. The handler uses those IDs to fetch the resource when it wants current state. This design is called a thin payload.